An engineer at a property management firm wants Claude to query a maintenance ticketing service from Slack. He wonders whether the service's key could show up in the conversation, especially since one debug endpoint echoes request headers back.

With Claude Tag Bundle credentials, the key is stored in a Bundle and Claude Tag adds it, or an access token obtained with it, to Claude's requests. Claude Tag doesn't give Claude the secret. No response from the Claude Tag API (beta, Claude Enterprise organizations only) holds the secret either, so creating, listing or reading a credential doesn't return it.

The echoing endpoint is the exception to check. Claude does read the outside service's responses, so it sees the secret if the service repeats it. A credential covers every path unless path prefixes are sent, so he can send prefixes that leave the debug endpoint out.